Hard-coding the limits of Claude Fable 5.2 into an application is not the only option. Both the limits and the capabilities of `claude-fable-5-2` can be retrieved by software, which suits a tool that wants to check what the model supports before working with it. On Claude Platform, these programmatic queries go to the Models API.